No tenant-specific value has to be filled in when approving Entra single sign-on for the Claude Office add-in. The consent link uses the `/organizations/` path segment, which works out the tenant from the account that signs in, so one link serves all customers unchanged. It carries the client ID `c2995f31-11e7-4882-b7a7-ef9def0a0266` and redirects to `https://pivot.claude.ai/auth/callback`. This link is the Entra SSO admin consent URL from `/claude-for-msft-365-install:consent`:

```
https://login.microsoftonline.com/organizations/adminconsent?client_id=c2995f31-11e7-4882-b7a7-ef9def0a0266&redirect_uri=https://pivot.claude.ai/auth/callback
```